# Worked example: one month of cost from the Claude API analytics endpoint

A finance analyst wants March 2026 spending from the Claude API's beta Get Cost By Dimension endpoint. The first request asks only for a total:

```
GET /v1/organizations/analytics/cost?starting_at=2026-03-01T00:00:00Z&ending_at=2026-04-01T00:00:00Z
```

Because it sets no `group_by[]` and no `time_bucket_width`, one row aggregates the entire range.

The required `starting_at` is inclusive and must be a timezone-aware RFC 3339 timestamp. It cannot precede 2026-01-01T00:00:00Z, and on the first page its UTC day must be no more than 456 days before the current UTC day. `ending_at` is exclusive, so midnight on April 1 closes March. The range may span at most 31 days, which March fills exactly. Had the analyst omitted `ending_at`, it would have defaulted to the earlier of now and `starting_at` + 31 days.

A value in the last second of a minute counts as the start of the next minute, for both parameters. Writing `ending_at=2026-03-31T23:59:59Z` would therefore mean the same as `2026-04-01T00:00:00Z`.

Next the analyst looks at one day, hour by hour and per model:

```
GET /v1/organizations/analytics/cost?starting_at=2026-03-10T00:00:00Z&ending_at=2026-03-11T00:00:00Z&time_bucket_width=1h&group_by[]=model
```

Setting `time_bucket_width` makes `ending_at` mandatory. The response now has a row for each pairing of model and hour that has cost, ranked by spend or ordered by time bucket. All such pairings are returned across pages, so the analyst keeps paging until the report ends.

One caution applies to later reports: with `claude_project_id` or a tag in `group_by[]`, the maximum span can be shorter than 31 days and `ending_at` can be required.